**Asking a server what it speaks before calling it**

Lucía writes both halves of a library-catalog tool on the Model Context Protocol (MCP). She wants the client to learn the server's versions ahead of time and has sketched a custom "versions" call for it. Her colleague Ben would rather skip the extra round trip.

MCP revision `2026-07-28` already has that call, `server/discover`, and allows both approaches. Servers MUST implement `server/discover`, so Lucía's server needs it whatever the client does. For clients it is optional. A client MAY call it before sending any other request to learn the server's supported versions up front.

Ben's route is also valid. A client may invoke any RPC inline and handle `UnsupportedProtocolVersionError`, the error listing the server's supported versions, if its preferred version is not supported. Lucía drops her custom call and implements `server/discover`.